**Six cache miss reason types in the Claude beta Messages API**

Six types can stand as the reason for a cache miss in the Claude beta Messages API. Three of them refer by name to a change in the model, the system or the tools: `BetaCacheMissModelChanged`, `BetaCacheMissSystemChanged` and `BetaCacheMissToolsChanged`. Those three are only half of the list, since another three exist alongside them. The union that covers all six is `BetaCacheMissReason`.